An app that returns tool results to Claude through the Claude API must send more than the results themselves. The request also needs the thinking blocks, which are the blocks holding a summary of Claude's reasoning or no text, plus an encrypted signature. Code that rebuilds conversation history should neither edit these blocks nor filter out the ones without text, since each should be passed back unchanged.